Mateus, a backend developer, has an old SSH key for GitHub on his machine but does all his git work over HTTPS. He wants Claude Code to stop trying that key when he adds a plugin catalog by its short GitHub name.

The SSH attempt is the default. For a marketplace (a plugin catalog) given as a GitHub `owner/repo`, Claude Code clones over SSH when an SSH key for GitHub looks configured, and it falls back to HTTPS if that clone fails. The environment variable `CLAUDE_CODE_PLUGIN_PREFER_HTTPS=1` makes Claude Code skip the SSH attempt. Mateus sets it in his shell before adding the marketplace:

```shell
export CLAUDE_CODE_PLUGIN_PREFER_HTTPS=1
claude plugin marketplace add anthropics/claude-plugins-official
```

For a repository that needs authentication, his git credential helper must hold a token, since Claude Code turns off git's prompts.